**What a `send_to_user` tool solves in async workflows**

`send_to_user` is a sample tool, not tied to any one model, that lets Claude send the user a message. It addresses a gap in async tools on the Claude Messages API. Claude can report on a finished call and then call `wait` to pause for another one, which makes the report text before a tool call. Some models can return such text as a `thinking` block that is empty at the default `thinking.display`. An application that must display the report should offer this kind of tool, knowing that Claude can still write text and then call `wait`.